Amara, a front-end engineer at a hotel booking site, builds the cards that appear in the chat. She wants to be sure a card never shows a room or price that the assistant composed itself. Her teammate has a related question about a helper agent that crunches sales data for hotel operators.

Anthropic's commerce agents guide (September 2, 2026) says writes and renders accept only server-issued IDs, tracked in a per-session record, and it extends that rule to both cases. Presentation tools, the tools that render UI components, take IDs. The server then fills in the product, order, or change records itself, so a card only renders records the server supplied.

Delegates are covered as well. The guide's merchant analysis subagent reads data but never adds to the set of IDs the agent may write to.